# Worked example: one round trip through a two-way Claude Code channel

This example traces a chat message through `webhook.ts`, a TypeScript channel built on `@modelcontextprotocol/sdk`. A channel is an MCP server that pushes events into a Claude Code session. The feature is in research preview and must be explicitly enabled for Team and Enterprise organizations.

**Inbound.** The server, named `webhook`, accepts chat on `POST /`. Suppose it emits a notification whose `content` is `is main green?` and whose `meta` is `{ chat_id: '7' }`. Claude receives:

```text
<channel source="webhook" chat_id="7">
is main green?
</channel>
```

The `content` string has become the tag body and the `meta` entry has become an attribute. The server never set `source`; that value is taken automatically from its configured name.

**Routing.** The `instructions` string in the `Server` constructor links the tag to the tool: `'Messages arrive as <channel source="webhook" chat_id="...">. Reply with the reply tool, passing the chat_id from the tag.'`

**Tool shape.** At startup Claude queried the `ListToolsRequestSchema` handler and found a tool named `reply`. Its `inputSchema` is an `object` with two required strings: `chat_id`, the conversation to reply in, and `text`, the message to send.

**Invocation.** A call to `reply` triggers the `CallToolRequestSchema` handler. It confirms `req.params.name === 'reply'`, reads both values from `req.params.arguments`, sends the message outbound and returns `{ content: [{ type: 'text', text: 'sent' }] }`. Any other tool name makes it throw an error.

**Outbound.** A real bridge would POST to its chat platform. This local version streams replies over `GET /events` using Server-Sent Events (SSE), which you can watch live from another terminal:

```bash
curl -N localhost:8788/events
```